A release manager named Tomás is tidying his team's copy of the Zoom plugin for Claude, from Anthropic's knowledge-work-plugins repository. He wonders which file in the Meeting SDK Web Client View folder the skill depends on, and whether the method names written there can be trusted for next week's launch.

The folder's preflight runbook answers both questions about itself. The skill's entrypoint is `SKILL.md`. `RUNBOOK.md` calls itself "an operational convention (recommended), not a required skill file."

On names, the runbook warns that SDK and API names can drift by version. Before release, Tomás should validate the current names against the docs or raw docs. The runbook points to the official page `https://developers.zoom.us/docs/meeting-sdk/web/` and to raw docs in the repository such as `raw-docs/developers.zoom.us/docs/meeting-sdk/web/client-view/`.